# How to answer a `tool_use` response with the Anthropic Python SDK

A Claude API response whose `stop_reason` is `"tool_use"` is asking your application to run tools and report back. These steps follow the traditional tool calling loop in the Claude Cookbook's programmatic tool calling tutorial (November 24, 2025), which uses three mock expense functions as tools.

1. **Record Claude's turn.** Before running anything, append the whole `response.content` to `messages` under the `assistant` role.
2. **Find the tool use blocks.** Walk through `response.content` and keep the blocks that are a `BetaToolUseBlock` or a `ToolUseBlock`. From each, read `name` (which tool), `input` (its arguments) and `id` (the identifier of this call).
3. **Run the function.** A dict that maps tool names to Python functions does the dispatch, and `**` unpacks the input as keyword arguments.
4. **Wrap the output.** Build a `tool_result` block whose `tool_use_id` equals the `id` of the call it answers. The tutorial turns the return value into text with `str(result)`.
5. **Send the results together.** Gather every `tool_result` in a list, append that list as one `user` message, and then call the API again.

```python
from anthropic.types import ToolUseBlock
from anthropic.types.beta import BetaToolUseBlock

tool_functions = {
    "get_team_members": get_team_members,
    "get_expenses": get_expenses,
    "get_custom_budget": get_custom_budget,
}

if response.stop_reason == "tool_use":
    messages.append({"role": "assistant", "content": response.content})
    tool_results = []
    for block in response.content:
        if isinstance(block, (BetaToolUseBlock, ToolUseBlock)):
            tool_name = block.name
            tool_input = block.input
            tool_use_id = block.id
            result = tool_functions[tool_name](**tool_input)
            content = str(result)
            tool_results.append({
                "type": "tool_result",
                "tool_use_id": tool_use_id,
                "content": content,
            })
    messages.append({"role": "user", "content": tool_results})
```

Each pass adds two messages to the conversation, one from the assistant and one from the user, however many tools Claude called.